`/litigation-legal:matter-intake` and `/litigation-legal:demand-received` are two commands of the litigation-legal plugin in anthropics/claude-for-legal on GitHub. The first brings in a new matter: it asks uniform intake questions, writes matter.md and history.md, and appends an entry to the portfolio log. The second triages an inbound demand, providing an options analysis and a portfolio cross-check, and hands off to matter intake if the demand graduates into a matter.